**One-turn reminders and mid-loop user input**

Two kinds of new text have their own handling on Claude models with preserved thinking, including Claude Sonnet 5.6 and Claude Fable 5.2. If the user types something while Claude is in a tool loop, those words belong in the user message of the Claude API request. If the application wants to remind Claude of something for a single turn, removing an ordinary system message afterward would invalidate later thinking. On models that accept system messages, such a reminder goes in a system message that clears itself.